**Turning off all Zoom AI Companion features takes a bool, so I assume turning them all on needs one too?**

No. In the Zoom Meeting SDK for Windows, `TurnOnAllAICompanions()` takes no arguments. The bool you are thinking of is `deleteAssets`, which belongs to `TurnOffAllAICompanions(deleteAssets)` and decides whether meeting assets are kept or deleted.

For switching everything on, the example in the partner-built Zoom plugin of Anthropic's knowledge-work-plugins repository checks two methods on `IMeetingAICompanionController` before making the call: `IsTurnOnAllAICompanionsSupported()` first, then `CanTurnOnAllAICompanions()`.

```cpp
if (aiCtrl->IsTurnOnAllAICompanionsSupported()) {
    if (aiCtrl->CanTurnOnAllAICompanions()) {
        aiCtrl->TurnOnAllAICompanions();
    }
}
```